**`allowedWorkspaceFolders` and WSL sessions**

`allowedWorkspaceFolders`, the Claude Desktop on 3P (third-party deployments) key that lists the folders Claude can use, places a requirement on Code sessions in WSL: bubblewrap and socat must be installed in the distro. Even under the list, the session's shell commands can read the Windows drives mounted under `/mnt`. The limits are also replaceable. Claude Code's server-managed settings, among others, can remove the session's sandbox and `blockReadsOutsideWorkingDirectories`.